# How the Anthropic Rust SDK organizes its client

The Anthropic Rust SDK (`anthropic-sdk-rust`) sorts its API methods by resource. A program first calls an accessor on the client, such as `client.messages()`, `client.models()`, `client.files()`, `client.skills()`, `client.user_profiles()` or `client.organization()`, and then calls a method on that accessor. Each method accepts a params struct, and awaiting the call produces the response type that belongs to that method.

The messages accessor shows the pattern well. It has three methods:

| Method on `client.messages()` | Endpoint | Awaited type |
| --- | --- | --- |
| `create(MessageCreateParams)` | `POST /v1/messages` | `Message` |
| `create_stream(MessageCreateParams)` | `POST /v1/messages` | `EventStream<MessageStreamEvent>` |
| `count_tokens(MessageCountTokensParams)` | `POST /v1/messages/count_tokens` | `MessageTokensCount` |

The first two rows share an endpoint and a params type. They differ in what comes back: `create` yields a complete `Message`, and `create_stream` yields a stream of `MessageStreamEvent` values. Token counting stands apart, with its own path, its own `MessageCountTokensParams` struct and its own `MessageTokensCount` result.

Model information sits under a smaller accessor with two methods. Passing `ModelRetrieveParams` to `client.models().retrieve` sends `GET /v1/models/{model_id}` and gives back one `ModelInfo`. Passing `ModelListParams` to `client.models().list` sends `GET /v1/models` and gives back a `Page<ModelInfo>`.

The struct names in these examples are built from the resource and the action. `MessageCreateParams` goes with creating a message, `ModelRetrieveParams` with looking up a single model, and `ModelListParams` with listing models.